Clearing a Claude Tag setting means setting it to `null` so that a Slack channel or workspace inherits the value again, and it can widen where Claude answers. Clearing a stored `false` can turn Claude on. Clearing a guest policy of `restrict` can let Claude answer while a Slack guest is in the channel. This applies to the Claude Tag API, in beta for Claude Enterprise only.